**The `tool.call` event for Claude Code mods**

`tool.call` fires each time Claude is about to use a tool in Claude Code. A mod, which is a plugin with a JavaScript or TypeScript hooks module (v2.1.287 or later), registers a hook (event handler) for it through `on`. When that hook returns `next(e)`, passing the event along, the tool runs as usual.

```javascript
on('tool.call', async ($, e, next) => {
  // Let the tool run as usual
  return next(e)
})
```